**Practice exam: upgrading the MCP tunnel Helm chart**

The questions cover Anthropic's Helm chart for MCP tunnels on Claude Platform (research preview), used with programmatic access, where the setup component authenticates through Workload Identity Federation.

**1. A 1.x values file contains `api.wif.tunnelId`. What does the move to chart 2.0.0 involve?**
There are two changes in two places. Before upgrading, relocate the `tnl_...` ID to `tunnel.id` in `values.yaml` and remove the old key. In the Console, switch the federation rule's scope from `org:manage_tunnels` to `workspace:manage_tunnels`.

**2. An operator removes the old key but leaves `tunnel.id` unset. Is the release in danger?**
No. The `mcp-tunnel` Secret already stores the tunnel ID, and a re-run of the setup component reuses it. Filling in `tunnel.id` is worthwhile because the values file then stays accurate.

**3. Write the command that applies a new replica count.**
Edit `values.yaml`, then run:

```bash
helm upgrade mcp-tunnel \
  oci://us-docker.pkg.dev/anthropic-public-registry/charts/mcp-tunnel \
  --version 2.1.0 \
  -n mcp-tunnel \
  -f values.yaml
```

The same command applies changes to routes and NetworkPolicy.

**4. Can `--version` be dropped for a small change?**
It can't be dropped safely. Leaving it out of any `helm upgrade` risks pulling a newer chart unexpectedly.

**5. A token rotation checklist ends with "revoke the setup component's API token." Is the step valid?**
It isn't. The setup component uses Workload Identity Federation, so a tunnel token rotation in this mode leaves no API token to revoke.